A request to `https://api.zoom.us/v2` followed by a path beginning with `/number_management/` matches the pattern of the Zoom Number Management API. The Zoom plugin in Anthropic's `anthropics/knowledge-work-plugins` repository records that base URL, and each endpoint it lists for this API carries the same prefix, whether it concerns plans, SIP groups or SMS campaigns.

```
GET https://api.zoom.us/v2/number_management/plan
GET https://api.zoom.us/v2/number_management/sip_groups
GET https://api.zoom.us/v2/number_management/sms_campaigns
```